`platform.claude.com/keys/linked-platforms` is the address of a customer's Linked platforms page, which lets them unlink your app from Linked billing whenever they choose. Anthropic sends your app no word of it, so your product has to discover the change for itself. Linked billing belongs to Claude Platform OAuth, a Beta Service: its endpoints, parameters and behavior can change during the beta, and it might not be suitable for production use.